**Troubleshooting an Enterprise Frontier Safeguards workspace setup**

These entries apply to companies setting up Enterprise Frontier Safeguards (EFS) for their customers on Claude Platform, using the Claude Console or the Admin API.

**The Admin API returned `baa_confirmation_required`.** Switch to the Claude Console. On the Workspaces page, follow **Create workspace** and choose **Enterprise Frontier Safeguards**, your bucket in both storage settings, and your customer-managed key if you have one.

**We need approval of one user profile for our whole application.** Use the Console for this case as well, since it can request the approval. When the page asks about your end users, decide with the test for promptable and non-promptable offerings. After a **No**, you pick such a profile or have setup create it, which passes your answer to Anthropic.

**Transcripts or Safety Cases aren't arriving.** Transcripts are readable copies of prompts and responses. Compare the workspace's two storage fields, because delivery might fail when they name different buckets. With the Admin API, set `safeguards_storage` and `transcripts_storage` to one bucket, and add `external_key_id` if you use a key. In Go and C# these are `SafeguardsStorage`, `TranscriptsStorage` and `ExternalKeyID`. Java and PHP use `safeguardsStorage` and `transcriptsStorage`, with `externalKeyId` in Java and `externalKeyID` in PHP.

**Access Transparency seems to miss some requests.** Access Transparency records access to covered data by Anthropic personnel. If you enabled EFS on a workspace that was already carrying traffic, some requests can stay uncovered for as long as they're kept.